**Q: How do I see which installation settings exist for one of our organization's plugins? Using the Anthropic SDK for TypeScript.**

Call `list` on `client.organization.plugins.installationSettings`, with the plugin's ID first and a params object second:

```ts
const settings = await client.organization.plugins.installationSettings.list(
  pluginID,
  { ...params },
);
```

The Anthropic TypeScript SDK sends this as GET /v1/organizations/plugins/{plugin_id}/installation_settings and returns a `PluginInstallationSettingsPageCursor`. The SDK property is camelCase (`installationSettings`), while the URL segment uses an underscore (`installation_settings`). Of the three methods on this resource, `list` is the only one that starts with the plugin ID. The other two, `update` and `remove`, start with the target that identifies a single setting.